A contractor joining a farm-equipment rental site has just run `ant apply` on the repository's agent and environment files. She knows the agent by its file, `./agents/summarizer.md`, but starting a session calls for an ID, and she is about to ask a teammate for it.

The answer is in `claude-lock.json`. After `ant apply`, that file is where the IDs of Claude Managed Agents agents and environments can be read. Each entry under `resources` takes its name from its file, and each has an `id`. She finds the entry named `./agents/summarizer.md`, copies its `id`, does the same for the environment's entry, and passes both to the `ant` CLI:

```bash
ant beta:sessions create \
  --agent agent_011CYm1BLqPXpQRk5khsSXrs \
  --environment-id env_01595EKxaaTTGwwY3kyXdtbs \
  --title "Summarization task"
```

The IDs shown are examples and get replaced with the ones from her lock file.